A QA engineer sends app screenshots to Claude through the Claude API and offers a tool that enlarges a chosen rectangle. Her message contains only the picture and the question, and she wonders how Claude is supposed to know what numbers count as valid positions.

The Claude Cookbook zoom-tool pattern for the Anthropic Python SDK puts that information in the prompt. A text block before each image states its index and dimensions, for example `Image 0 (1325x777 pixels):`, and the question text states the convention: absolute pixels, origin at the top-left corner. Together they tell Claude exactly which pixel space it is working in.

```python
content.append({"type": "text", "text": f"Image {i} ({view.width}x{view.height} pixels):"})
# the image block follows; after all images comes the question:
content.append({
    "type": "text",
    "text": (
        "Coordinates are absolute pixels with the origin at the top-left corner. "
        f"\n\nThe question is: {question}"
    ),
})
```

The variable `view` is the pre-resized copy that Claude sees, so the stated size is that copy's size.